**The consent rule for `setManualFiatValue`**

`setManualFiatValue` is the TRES mutation that changes a sub-transaction's fiat value so it lines up with an invoice or bill amount. The `tres-invoice-bill-matching` skill in the TRES Finance plugin for Claude Code tells Claude never to run it without a clear yes, even when the user's original request implied closing the invoice. The skill's reason is that fiat alignment is a separate write that needs its own consent. If the user says no, the match still proceeds, but the invoice or bill may stay partially paid.